Before routing protected health information (PHI) to a Claude API workspace, check whether the workspace uses Enterprise Frontier Safeguards, abbreviated EFS. If it does, PHI must stay out of it. The reason is that EFS lies outside the Business Associate Agreement (BAA) that underpins HIPAA readiness, and Anthropic does not count it as a HIPAA-eligible service. Having a signed BAA does not bring an EFS workspace into coverage.